**Wait tool placement for threaded async conversations (Python)**

For async tools on a message thread, the wait tool is one of the `tools` you send when the thread starts. Message threads are a Claude Messages API beta (header `message-threads-2026-08-12`) that holds the conversation on the server for a short time. Only the create request, marked `"thread": {"type": "create"}`, may carry `tools`. Continue requests may not, so a thread created without the wait tool never gains it.

```python
import anthropic

client = anthropic.Anthropic()
reply = client.beta.messages.create(
    model="claude-opus-5-6", max_tokens=16000,
    tools=tools,  # your tool list, including the wait tool
    messages=history,  # the full conversation so far
    thread={"type": "create"},
    betas=["message-threads-2026-08-12"],
)
```